**I heard skills replaced custom commands. Are my `.claude/commands/*.md` files dead now in Claude Code?**

No, they still work. A Markdown file in `.claude/commands/` is the older format, and Claude Code continues to load it. Its frontmatter, the YAML block between `---` markers at the top of the file, supports the same fields as a skill's with two exceptions: `name` and `paths`.

For new work, prefer a skill, because skills can also carry supporting files such as scripts. Converting an existing command means moving it into a folder as `SKILL.md`:

```text
.claude/commands/deploy.md  ->  .claude/skills/deploy/SKILL.md
```

The folder name becomes the command, so you still type `/deploy` after the move.